**msg_type 12 and msg_type 13 on Zoom media streams**

Receiving msg_type 12 obliges a client to send back msg_type 13, and a client that stays silent has its connection closed. That requirement holds on both WebSockets involved, the signaling one used for control and the media one used for data. These two message types make up the required heartbeat of Zoom Realtime Media Streams (RTMS), as documented by zoom-rtms, a reference skill in the Zoom Plugin in the anthropics/knowledge-work-plugins repository.